**Minimum value of `budget_tokens`**

For extended thinking, the deprecated fixed-budget setting on the Claude API, `budget_tokens` accepts 1,024 as its lowest value. The boundary is inclusive, so this setting meets the minimum:

```json
{"thinking": {"type": "enabled", "budget_tokens": 1024}}
```

Anything smaller returns a 400 `invalid_request_error`:

```text
thinking.enabled.budget_tokens: Input should be greater than or equal to 1024
```